`{"type": "enabled", "model": "<model id>"}`, set as the `advisor` member of an agent's `multiagent` block, attaches an advisor to a Claude Managed Agents (beta) session. The advisor is a second model that the session's primary thread can consult in the middle of a turn. Its role is strategic guidance: laying out an approach before work begins, finding a way forward when the agent is stuck, or looking over the work before the agent finishes.

```json
"advisor": {"type": "enabled", "model": "<model id>"}
```